**Doesn't the Claude API need a special error block type for failed tool calls? I assumed a failure had its own shape.**

It doesn't. A failure uses the same `tool_result` block as a success, and the `is_error` flag is the only thing that sets it apart. Both have `"type": "tool_result"`, a `tool_use_id` equal to the `id` of the `tool_use` block in which Claude requested the call, and `content`. For a failure, `content` carries the error text. Side by side in Python, where `block` is the `tool_use` block, `result` the tool's output and `exc` a caught exception:

```python
# success
{"type": "tool_result", "tool_use_id": block.id, "content": json.dumps(result)}

# failure
{"type": "tool_result", "tool_use_id": block.id, "content": str(exc), "is_error": True}
```